# How to bring a Managed Agents session to a full stop on Google Cloud

Taking away Google Cloud access leaves the work in motion. On Claude Models on Google Cloud (Anthropic managed), a Claude Managed Agents (beta) session that is running continues after access is revoked, and so does a scheduled deployment, which starts sessions on a schedule. Use the Managed Agents controls in this order.

1. **Interrupt.** Send the `user.interrupt` event with nothing else alongside it. The model response stops immediately, although a tool call in progress can complete first.
2. **Deal with the schedule.** If a deployment starts the agent, pause it so that no new scheduled run begins. A paused deployment still accepts manual runs. Archive it instead when the schedule should end permanently. Neither action touches sessions that are already running, so each of those needs step 1.
3. **Rotate keys.** When a key might be exposed, rotate it at the service that issued it.
4. **Close workflow runs.** An interrupt ends no workflow run, and an open run can keep the session `running`. If any are open, also send a `user.message` asking the agent to stop them.
5. **Wait for `idle`.** Archiving and deleting are both unavailable while a session is running.
6. **Archive or delete.** Archiving preserves the history and blocks new events. Deleting is permanent and removes the record, the events, and the sandbox.

Two limits apply. Whatever the agent did or sent before the interrupt remains done, since an interrupt reverses nothing. Archiving the agent is also no shortcut, because its running sessions are not stopped by it.